**Validating file writes for security in a Claude Code plugin**

Validating all file writes for security is a job for hooks, the event-driven automation in Claude Code plugins. The hook-development skill helps create them. Before deployment, one script checks the hooks.json structure and another tries a hook on sample input:

```bash
# Validate hooks.json structure
./validate-hook-schema.sh hooks/hooks.json

# Test hooks before deployment
./test-hook.sh my-hook.sh test-input.json
```

Arranging the hooks and configuration files afterward falls to the plugin-structure skill. Both skills belong to plugin-dev (the Plugin Development Toolkit), whose README presents these three steps as its validation-plugin use case.